`get_text(response)` is a Python helper in the Claude Cookbook guide "Summarization with Claude" that returns the joined text blocks of a Claude API response. When the response holds no text block, for example because the whole `max_tokens` budget went to thinking, it raises a `ValueError` that reports `response.stop_reason`. A `stop_reason` of `'max_tokens'` means `max_tokens` should be raised.

```python
def get_text(response):
    text_blocks = [block.text for block in response.content if block.type == "text"]
    if not text_blocks:
        raise ValueError(
            f"No text block in response (stop_reason={response.stop_reason}); "
            "if stop_reason is 'max_tokens', raise max_tokens."
        )
    return "".join(text_blocks)
```